**`/sandbox` reports in Claude Code 2.1.361**

`/sandbox` received an improvement in Claude Code 2.1.361, which was released on January 6, 2027. The command gained two pieces of reporting. It says when files are open to commands, and it names the login files that commands can read, so a user can see which ones they are.